A recipe app runs its menu-planning agent's commands on its own servers. The developer assumes that because execution is local, nothing about a run is kept elsewhere, and he is surprised that last month's test conversations still exist.

This is expected with self-hosted sandboxes in Claude Managed Agents (beta). Sessions are stateful resources, and their transcripts persist until you delete them. Self-hosting moves tool execution, while tool inputs and outputs still flow to Managed Agents on Anthropic's side.

The feature is not eligible for zero data retention (ZDR). The one exception is self-hosted Managed Agents under Legacy ZDR. Self-hosted Claude Managed Agents means running the whole service on your own infrastructure, which goes beyond hosting only the sandboxes.

To clear the old test runs, the developer has to delete them; running a worker on his own hardware does not remove transcripts.